The Enterprise Admin Console, Anthropic's beta web console for Claude Desktop on third-party clouds, delivers settings at sign-in: each person's app gets its settings when that person signs in. Model requests keep going to the organization's inference provider on Amazon Bedrock, Google Cloud, or Microsoft Foundry. Anthropic described this behavior on September 8, 2026.